**Q: New to Slack bots here. I figured my event handler should start the Claude Managed Agents session, wait for it to finish, and then respond to Slack. Is that the right flow?**

A: It isn't, because Slack retries any event that doesn't get a 2xx response within 3 seconds. The handler must return before the session finishes. The Slack × Claude Managed Agents bridge in Anthropic's claude-quickstarts repository does four things in order: it verifies the request signature, dedupes on Slack's `event_id`, fires `kickoffAgentSession()` without awaiting it, and returns 204 immediately. The reply reaches the thread later, after Anthropic's idle webhook tells the bridge that the session has gone idle.